A support agent removes a plugin that he never uses from Claude Desktop's setup, or tries to: the app won't let him. He files a ticket with the administrator of the company's third-party (3P) deployment, who publishes plugins through a `marketplace.json` file on the organization's gateway.

The behavior comes from Claude Desktop v19.9903.0 (2026-12-10). In 3P deployments, plugins marked `required` in a `marketplace.json` on an organization's gateway or configuration server began to be reinstalled by the app at each sync, and people can't remove them.

The administrator has two markings to choose from. She keeps `required` for plugins that everyone must have. For the plugin in the ticket, which is optional for support staff, she marks it `auto_install`, and that lets people remove it.